**Claude answered in bullet points as instructed until compaction, then stopped. I assumed system-role messages were exempt from summarizing.**

They aren't exempt. Mid-conversation system messages, the `role: "system"` entries inside `messages`, get summarized along with everything else when they fall within the compacted turns. After that, their text instructions stop applying, and so do any per-message effort levels they set. Tool changes are the one part that can carry over, through the `inline-tools-2026-09-15` beta header. To restore your bullet-point rule, state it again in a `role: "system"` message placed directly after the new `user` message of your next request. This is how the Claude API's compaction beta (header `compact-2026-09-04`) handles these messages.